Lyrenth offers a free API key at https://lyrenth.com/signup. According to the plugin's listing in the Claude marketplace, getting the key takes about a minute. Lyrenth is a plugin that reads any public URL and returns an AIDocument, its term for clean Markdown with the page's title, description and structure, minus navigation and boilerplate.